**`future.result(timeout=timeout)` as a bash command deadline in Python**

`future.result(timeout=timeout)` enforces the deadline in this Python helper for the Claude API bash tool (`bash_20250124`). Here `session` is the application's own bash session object, whose process was started in its own process group. A single-worker thread pool runs `session.execute_command`, and the default wait is 30 seconds. On `TimeoutError`, `os.killpg` kills the whole group, the session restarts, and the function returns a timeout message.

```python
import concurrent.futures
import os
import signal


def execute_with_timeout(session, command, timeout=30):
    with concurrent.futures.ThreadPoolExecutor(max_workers=1) as pool:
        future = pool.submit(session.execute_command, command)
        try:
            return future.result(timeout=timeout)
        except concurrent.futures.TimeoutError:
            os.killpg(session.process.pid, signal.SIGKILL)
            session.restart()
            return f"Error: command did not finish within {timeout} seconds"
```